Insight Health, the maker of the AI referral coordinator MagicDocs, had been running Claude Tag for three months when Anthropic's September 14, 2026 article appeared. Claude Tag (beta), which brings Claude into Slack as a teammate, worked in engineering and support channels free of protected health information (PHI). There it investigated production alerts, filed and de-duplicated tickets, reviewed pull requests (PRs), and carried context from one thread to the next. The team also used it for hiring, vendor negotiation prep, contract reviews (checking terms against call transcripts), and general business operations.